A laundromat chain's deployment pipeline already exposes the billing key as an environment variable, and a Python step should hand it over so that Claude can answer charge questions in Slack.

The step creates a credential on a Claude Tag Bundle, using the Claude Tag API (beta, Claude Enterprise organizations only) through the Python SDK:

```python
import os
import anthropic

client = anthropic.Anthropic()
secret = os.environ["BILLING_API_KEY"]

credential = client.beta.organization.claude_tag.bundles.credentials.create(
    "capp_011CZkZjLP1cWxj5EtMmdgbq",
    display_name="Billing API",
    allowed_hosts=["billing.example.com"],
    auth={
        "type": "bearer",
        "headers": [{"name": "Authorization", "value": f"Bearer {secret}"}],
    },
)
print(credential.id)
```

The Bundle's `capp_` ID comes first and is positional; the rest are keyword arguments. `ANTHROPIC_API_KEY` must hold an Enterprise Admin API key with `write:claude_tag`. The pipeline should keep `credential.id`, which begins with `apc_`, because later requests refer to the credential by it. Anyone who can work with Claude where the Bundle is attached can have Claude use this key, so limit its access.